Mei, a data scientist, asks Claude to analyze a dataset with a library that has to be downloaded first, and the code can't reach the internet. She assumes something is broken and messages her admin.

The likely cause is a default. In the unified Claude experience, which merges Chat and Cowork and runs code in an isolated cloud sandbox, network egress (outbound network access) is off by default for Enterprise. Her Claude Enterprise admin can choose among four options:

- off
- package managers only
- a custom list of domains
- all domains

For installing libraries, package managers only fits Mei's need without opening everything. A team that must reach a few named sites would use the custom list. Egress is one of the settings admins should check before piloting the unified experience.